**Request headers** is where a custom Claude OpenTelemetry destination gets its authentication. A destination tells the Claude API which observability endpoint receives spans, and the API sends the headers entered in this field with each request to that endpoint. A typical entry is the observability platform's API key header. Two cautions apply. Credentials belong only in header values, and once you save the destination, the Claude Console doesn't show those values again.